`signing_key_id` is the logged value to check on each self-hosted Claude Managed Agents server after a leak of the agent identity signing key: it should show the new key's ID. The response to a leak starts right away. Publish a key set that holds only a new key, clear your web host's cache, and restart every server with the new key. The leaked key stays out of the `published_key_files` setting.